**Q: I put `--cli` at the end of my `mcp-inspector` command and it didn't switch to the CLI. Order of flags shouldn't matter, should it?**

For the MCP Inspector launcher, order does matter. `mcp-inspector` reads arguments from the left and stops parsing at the first one it does not own. That argument and everything after it go to the selected client unchanged. In the first command below, `node` ends the launcher's parsing, so `--cli` is never read as a mode flag and is forwarded to the default web client. Launcher flags have to come first:

```bash
# --cli is forwarded, not used to select the client
mcp-inspector node build/index.js --cli

# the launcher sees --cli and selects the CLI
mcp-inspector --cli node build/index.js --method tools/list
```